A developer building review tooling for a travel-booking chatbot sketches a "leave a comment" box on each flagged case, imagining that teammates will post several notes back and forth before anyone finishes with it.

The design needs rethinking on Claude Models on Google Cloud (Anthropic managed). The Safety Cases API route for answering a case is:

```
POST /v1/compliance/review/cases/{id}/respond
```

Responding to a Safety Case closes it. The button should therefore be presented as the team's final answer, with drafts and discussion kept in the team's own tool.

In Google Cloud IAM, the permission behind this route is `complianceReviewCases.update`. Of the predefined roles, only `roles/claude.admin` includes it, and a caller with just `roles/claude.user` or `roles/claude.viewer` receives HTTP 403. Reading the case beforehand uses `GET /v1/compliance/review/cases/{id}` and the separate permission `complianceReviewCases.get`, which is Admin-only as well.